**Q: Do I need three separate compatibility checks for system messages in the transcript, self-clearing reminders and mid-run tool changes?**

One model check covers all three. On the Claude API, mid-conversation `{"role": "system", "content": "..."}` messages, reminders marked `clear_at: "next_user_message"`, and `tool_addition` / `tool_removal` blocks are available on the same models:

- Claude Opus 4.8, 5, 5.5 and 5.6
- Claude Fable 5, 5.1 and 5.2
- Claude Mythos 5, 5.1 and 5.2
- Claude Sonnet 5.5 and 5.6
- Claude Haiku 5.5

Headers are where they differ. Plain system messages need none. The reminders need the beta `mid-conversation-system-clear-at-2026-08-21`, and the tool blocks need `mid-conversation-tool-changes-2026-07-01` or `inline-tools-2026-09-15`. All three forms let you make the change while keeping the prompt cache.